**Our Claude Code self-hosted runners run on plain Linux VMs, with no Kubernetes. How do I restrict their outbound traffic to the Agent Proxy?**

Apply the runner egress rule, the outbound network rule for runners behind the self-hosted Agent Proxy (public beta). On a Linux VM, Anthropic's example is an nftables ruleset that defines the table `inet claude_runner`. Save it as root on the runner's VM at `/etc/claude-runner-egress.nft`.

Check three things first. The example assumes that the runner runs directly on the VM as the user `claude`. The VM needs the `nftables` package. The rule also doesn't match traffic from containers.

If you have a network firewall outside the VM, such as your cloud's, rely on it as the main control and treat nftables as a second layer. Without one, nftables is the only layer.